To survive occasional bad tool input, a playlist-curation service builds its Claude Opus 5.6 agent once at the top of a function and, after an error, tries looping over the same object again. The second attempt cannot work.

The object is the Claude API's Python tool runner, created by `client.beta.messages.tool_runner(..., stream=True)`, which yields one stream per turn. A consumed runner cannot be iterated again. When unparseable streamed tool input raises `ValueError`, recovery means constructing a new runner, so the constructor call belongs inside the retry loop:

```python
for attempt in range(3):
    runner = client.beta.messages.tool_runner(..., stream=True)  # fresh each time
    try:
        for stream in runner:
            ...  # consume events, mirror history
        break
    except ValueError:
        continue
```

The new runner starts from a conversation history that the service mirrored while iterating, because the Python runner exposes no `params` read.